After generating twenty realistic inputs for her invoice-summary prompt, Amara, a finance-tools developer, planned to check the results once and delete the inputs. The Claude Cookbook recipe "Generate synthetic test data for your prompt template" (August 2024), a Python notebook for the Claude API, gives such test cases two uses. The first is evaluation: Amara substitutes the generated values into her template and sees how Claude performs on realistic examples. The second is prompt improvement. She pairs each test case with a golden answer, meaning the ideal output for that input, and puts the pairs into her prompt as multishot examples, which are several worked input and output pairs. The recipe calls giving examples perhaps the best way to improve performance, and describes realistic inputs as half the battle in getting ideal pairs.